**New to vaults here. After I save a credential, what am I allowed to edit?**

Three things can be updated on an existing credential in a Claude Managed Agents (beta) vault, the store for an end user's third-party credentials:

- The secret values, which is how you rotate a token or key.
- `display_name`, the credential's label.
- `injection_location`, available only on environment variable credentials. It sets whether the secret is substituted into request headers, the request body, or both.

In the Python SDK these changes go through `client.beta.vaults.credentials.update(...)`. An MCP credential such as `mcp_oauth` has no `injection_location` to change. Structural fields are a separate group: `mcp_server_url`, `secret_name`, `token_endpoint` and `client_id` stay fixed once the credential exists, and changing one means archiving the credential and creating another.